`org_external_storage_draining` is a Claude Compliance API activity type meaning that External Storage, a storage bucket owned and registered by the organization, began draining. Draining begins when the workspace update or archive that detached the storage left no workspace using it. After that detach takes effect, no new data goes to the bucket. Data already in the bucket is kept until it expires.